Amara, a technical writer, is updating her company's onboarding guide for engineers who build Model Context Protocol (MCP) servers in Python. One step tells readers to press a button so that the server's tools appear. A new hire has reported that the button is missing, although the tools are already on screen.

The guide describes version 1 of the MCP Inspector, the browser-based debugger that comes with the Python MCP SDK. In version 1, you opened the Tools tab and clicked "List Tools" to see what the server provided. The `mcp dev` command now starts version 2 (Node.js 22.19 or later required), where the Tools tab lists the server's tools without any "List Tools" button. Amara can delete that step and write instead: turn on the switch on the server's card, then open the Tools tab.